**Q: If Claude Desktop goes through our Bedrock proxy with identity provider sign-in, I assume Claude Code sessions launched from the app need their own AWS credentials?**

They don't need separate ones. With identity provider sign-in for Amazon Bedrock in Claude Desktop on 3P (third-party inference), Claude Code sessions started from the app use the same token the user got from the OpenID Connect identity provider, as `AWS_BEARER_TOKEN_BEDROCK`. They also use the same proxy URL, the one set in `inferenceBedrockBaseUrl`. The proxy is the component that holds AWS credentials and calls Amazon Bedrock. Identity provider sign-in requires Claude Desktop 2.7032.0 or later.